A university student named Tobias spends his weekends looking for security flaws in developer tools. Before he puts hours into Claude Code, the agentic coding tool from Anthropic, he wants to read the rules for Anthropic's bug bounty.

He checks SECURITY.md, the security policy file in the anthropics/claude-code GitHub repository. Under the heading "Anthropic Bug Bounty," it does not spell out the guidelines itself. It says that Anthropic's Bug Bounty Program Guidelines are defined on Anthropic's HackerOne program page. HackerOne is also where, according to the same policy, Anthropic's security program is managed.

Tobias therefore goes to the program page to read the guidelines:

```
https://hackerone.com/anthropic
```

This address differs from the HackerOne submission form, which the policy gives separately for reporting validated vulnerabilities.